**Q: I trimmed my agent's tools way down and now it ignores the skills in our mounted repository. What did I break?**

Check whether you disabled `read`. In Claude Managed Agents (beta), discovering skills in a mounted GitHub repository depends on the `read` tool, which belongs to the agent toolset. That tool is on by default, so repository skills load without extra tool setup on an unmodified toolset. If `read` is turned off, the agent doesn't load repository skills at all, even when the files sit correctly at `.claude/skills/<skill-name>/SKILL.md`. Enable `read` on the agent again and start a new session, since the skill scan runs only once, at session start.